In its table of chemical liabilities, the developability reference of Binder Gauntlet (Anthropic's miniprotein binder skill in anthropics/life-sciences) marks D-P as an acid-labile bond that cleaves at low pH. It treats M and W, and also exposed H and C, as oxidation liabilities when side-chain relative SASA (solvent-accessible surface area) is above about 20%, and rates buried Met as low risk. The N-glycosylation sequon N-X-[S/T], with X ≠ P, is listed as well: it only matters if the protein is ever expressed in eukaryotic hosts, but it is still reported.